**Telling a Claude Managed Agent about a function that your application runs**

To let an agent on Claude Managed Agents call logic that lives in your own process, you describe that logic with a name, an explanation of its purpose, and a JSON Schema for its arguments. In Python, the Claude Cookbook's MongoDB fraud review example puts these under `name`, `description` and `input_schema`, as in this account-tracing tool:

```python
{
    "type": "custom",
    "name": "detect_fraud_ring",
    "description": "Trace the account's sender->recipient chain for circular-flow / mule / layering patterns.",
    "input_schema": {
        "type": "object",
        "properties": {"account_id": {"type": "string"}},
        "required": ["account_id"],
    },
}
```

The `"type": "custom"` entry is what marks the dict as a custom tool.